**One library, two generations of peers**

Tomasz writes the in-house Model Context Protocol (MCP) SDK for a logistics firm. Some of the firm's tools still use the older way of handing back long-running work, others use the new way, and he has been keeping two forks of the library.

A single SDK can serve both. The two surfaces are the experimental tasks feature in the `2025-11-25` release and the Tasks extension, `io.modelcontextprotocol/tasks`, and they are not wire-compatible. SEP-2663 (created 2026-04-27, Final) says implementations that need both can shim at the SDK level. Tomasz implements the experimental flow and the extension flow in parallel, then dispatches on two inputs: the negotiated protocol version and the client capability that the peer declared. For example, `2025-11-25` with `tasks.*` goes to the legacy flow, and `2026-06-30` with `io.modelcontextprotocol/tasks` goes to the extension flow.